# From everyday use to a scoped task: the sequence of the Anthropic–Diode Computers initiative

Anthropic's article of December 12, 2025 on its work with Diode Computers, a maker of custom circuit boards, moves through the early stages of the project in this order.

**Stage 1: existing practice.** Electrical engineers were already turning unstructured documentation into reference designs with Claude Code, then reviewing the output. A reference design captures the components a chip needs to be operational. The designs were written in Zener, Diode's domain-specific language for PCB schematics.

**Stage 2: a recognized gap.** The environment was novel. It had its own domain-specific tooling and called for deep subject matter expertise, which Anthropic said left room to improve Claude's agentic performance and its general understanding of the task.

**Stage 3: named failure modes.** Anthropic listed three common ways that attempts went wrong, without assigning them to a specific model version. An attempt could miss nuances in the datasheet about how circuits should be configured, misinterpret reference schematic images, or misunderstand or misuse Zener.

**Stage 4: a defined task.** The partners scoped an agentic task whose input was a chip's documentation and whose output was a full reference design in Zener. Doing it correctly required Claude to read many pages, understand dense technical writing and figures, and write a full configurable schematic that expressed every configuration and operating mode of the chip.

**Stage 5: a limited setup.** Claude got tools for reading and writing files and for executing bash commands. Beyond those it had the Zener compiler, the language's documentation and a few examples, and nothing else.